**Briefing for support managers: what to ask Claude about Chatbase agents**

**Background.** Chatbase, in the words of its Claude marketplace listing, is "an AI customer support platform and AI agent builder for customer service and customer experience." A team trains its chatbots, called agents, on a no-code knowledge base made from the team's private data, help center and documents. The official Chatbase MCP server is the connector through which Claude works with those agents.

**Reporting.** Claude can see analytics for each agent, covering ratings, escalations, sentiment and conversations. The listing offers a matching example request: "Write this week's support report for leadership." The tool list includes `chatbase_get_agent_analytics`.

**Lead follow-up.** The leads and customer data that agents gather are readable by Claude, for follow-up in a CRM. The example request here is "Rank today's leads as hot, warm or cold."

**Keeping answers current.** Two other example requests concern knowledge. One asks Claude to find the week's unanswered questions and turn the top ones into Q&A. The other tells it that a return window has moved from 30 days to 45 and asks it to update the agent.

**Running several agents.** An organization may want a separate agent for every store, brand or agency client. Claude can create, clone and update agents and configure their widgets and actions. The related tools are `chatbase_list_agents`, `chatbase_get_agent`, `chatbase_create_agent`, `chatbase_clone_agent`, `chatbase_update_agent`, `chatbase_update_agent_styles`, `chatbase_update_agent_auto_retrain` and `chatbase_delete_agent`.